# How to set up in-app Google sign-in for Claude Models on Google Cloud (Anthropic managed)

In-app Google sign-in lets people who use Claude Desktop on 3P (third-party inference) reach Claude Models on Google Cloud (Anthropic managed) with their own Google accounts. They click **Sign in with Google Cloud**, their browser handles the sign-in, and Claude Desktop keeps the resulting Google token on their device. The administrator creates the OAuth client behind this flow.

1. Bring every device up to Claude Desktop 19.28495.1 or later before deploying the method.
2. Open the Google Cloud project that's set up for the service and configure its OAuth consent screen. Under **Audience**, pick **Internal** when the project and your users belong to the same Google organization. In any other case, pick **External** and add each person under **Test users**. A test user's sign-in expires after seven days.
3. In the Google Cloud console, go to **APIs & Services > Credentials**, click **Create credentials > OAuth client ID**, and set the application type to **Desktop app**. Make a new client even when you already have one for Google Cloud's Agent Platform, so that Claude Desktop doesn't reuse an earlier sign-in with broader access.
4. Copy two values, the client ID and the client secret. Both go into the app's configuration.
5. Prepare your users for a checkbox that Google can display, labeled **See, create, edit, and delete your Anthropic-managed Claude Platform resources**. Sign-in finishes only if the user selects it.